When a colleague asks "is this okay?" about a vendor contract in a chat channel, a whole memo is more than the question needs. A reply of two lines plus a link can carry who the counterparty is, what kind of agreement it is, a verdict such as "NEEDS WORK", how many issues fall under each severity color, and who must approve:

```
[Counterparty] [type] — NEEDS WORK. 1🔴 (uncapped liability §8.2), 2🟠. Full review: [link]. Needs [GC] approval.
```

This is the Slack-sized summary, defined by the vendor-agreement-review skill of the commercial-legal plugin in Anthropic's claude-for-legal repository.